A sales rep would like help with cluttered files, unlogged calls and a flooded inbox, but she does not want anything moved, created or deleted without seeing it first.

Several of Anthropic's example uses for Claude in Chrome keep her in the approval loop. In Google Drive, Claude sorts files, creates a folder structure, moves files and flags duplicates and old files for review, and she approves the changes. For her CRM, Claude reads her calendar, matches attendees to Salesforce contacts and drafts activity logs for each call; she adds notes and approves before anything is created. In her inbox, Claude identifies marketing emails, newsletters and automated notifications, then presents them as a list for her to review before deleting in bulk.